**A hard bug report arrives in a low-effort support chat**

A support bot on the Claude API has been running at `low`, and a customer has just described a tricky failure. The answer to that very message should be written at `high`. Adding `{"role": "system", "content": [], "output_config": {"effort": "high"}}` immediately behind the customer's `user` turn does it, provided the turn has new input. Subsequent turns also run at `high` until a later message changes the level. The mechanism is per-message effort, in beta on select models.